# Code review: parsing artifact activities from the Claude Compliance API (Python)

A pull request added this handler for items in the `data` array returned by `GET /v1/compliance/activities`.

```python
def key_for(a):
    t = a.get("type")
    if t == "claude_artifact_sent_to_partner":
        return (a["claude_artifact_id"], a["partner_mcp_directory_server_id"])
    if t == "claude_artifact_organization_pin_updated":
        return (a["claude_artifact_id"], a["group_id"])
```

**Comment 1: the send key merges separate sends.** A member can send the same artifact to the same partner application twice. The field `claude_artifact_send_id` is a new tagged ID for every link created, so it keeps those sends apart.

**Comment 2: the partner ID may be missing.** On `claude_artifact_sent_to_partner`, `partner_mcp_directory_server_id` is optional and is absent when the member's Claude app did not report a valid MCP directory listing ID. Direct indexing suits `claude_artifact_partner_send_requested`, which always carries that field and `claude_artifact_id`. On both types the ID is app-reported and not independently verified.

**Comment 3: `group_id` is optional.** It holds the tagged ID of the group a pin is for, and it is absent for an organization-wide pin of the artifact named in `claude_artifact_id`.

**Comment 4: useful export details are dropped.** The send activity also gives the version served to the member at send time, the MIME type (such as `text/html`) and the size in bytes.

```python
def parse(a):
    t = a.get("type")
    if t == "claude_artifact_sent_to_partner":
        return {
            "send": a["claude_artifact_send_id"],
            "artifact": a["claude_artifact_id"],
            "version": a["claude_artifact_version_id"],
            "mime": a["mime_type"],
            "bytes": a["size_bytes"],
            "partner": a.get("partner_mcp_directory_server_id"),
        }
    if t == "claude_artifact_organization_pin_updated":
        return {
            "artifact": a["claude_artifact_id"],
            "group": a.get("group_id"),  # None: whole organization
        }
```